**Q: Tearing down the openshell-policy demo. Local cleanup leaves the agents in my workspace, right?**

Right. In the openshell-policy demo of anthropics/claude-quickstarts, the agents and environments that `make apply` created stay in your workspace until you archive them in the Console.

For the local side, first stop the three services (dispatcher, reviewer and audit collector) with Ctrl-C. Then delete the demo's OpenShell sandboxes and remove its state:

```sh
openshell sandbox list --selector app=openshell-policy --names | while read -r name; do openshell sandbox delete "$name"; done
rm -rf state/demo state/ocsf state/denied state/audit state/ledger.jsonl state/environments.yaml
```

The first line lists the sandboxes that match the selector `app=openshell-policy` and deletes each by name. The second removes the demo's copy of the policy tree, the ledger and the other state files.